A site reliability engineer at a company that uses Claude through Google's Vertex has watched a friend leave Claude Code working in a loop that sets its own pace. She asks whether she can do the same on her provider. With Claude Code 2.1.248 she can. That release changed the `/loop` command so that two of its behaviors are always available, including on Bedrock, Vertex and Foundry.

The first is self-paced dynamic mode. The second is the no-prompt autonomous default, which is what `/loop` uses when it is run with no prompt:

```
/loop
```

Her teammates who connect through Bedrock or Foundry get both behaviors as well, as long as they run version 2.1.248 or a later version that keeps this change.